**Managing agile projects and sprints in natural language**

An AI assistant can manage agile projects, sprints, work items and development workflows from requests written in natural language, according to one listing in the Claude marketplace on claude.com. The product behind that claim is the Zoho Sprints MCP Server, a Model Context Protocol server offered as a connector. It appears in the marketplace under the name Zoho Sprints, at claude.com/marketplace/plugins/zohosprints.